A museum's audio-guide team generates exhibit scripts with the Claude API and wants a lower bill at the same quality. They test one model tier and effort level at a time against their eval, a procedure called a cost walk in which each pairing is a cell. Their results sheet holds only a score and a cost per cell, and nobody trusts it.

Four honesty rules apply to every probe in the walk, and each can become a column in the sheet. First, a single run is recorded as pass or fail against the quality floor, never as a rank. Second, a step to higher effort earns credit only after realized thinking tokens show that the dial responded. Third, cost is treated as cache-cold, so the cell is either warmed or annotated. Fourth, the billing basis is stated, because a harness ledger can price cached tokens differently from API billing.